**Support thread: "My token meter reads zero after every summary"**

**Ticket.** Our service uses on-demand compaction (Claude API, beta header `compact-2026-09-04`) to have `claude-opus-5-6` summarize long chats. We add up `usage.input_tokens` and `usage.output_tokens` per call, and these calls contribute nothing. Did they run at all?

**Reply.** Check two fields. A completed compaction has `stop_reason` equal to `"compaction"`, and `content` holds a lone block of type `compaction`, without any reply or thinking next to it. The tokens are reported one level deeper. A sample `usage` object looks like this:

```json
{
  "input_tokens": 0,
  "output_tokens": 0,
  "iterations": [{ "type": "compaction", "input_tokens": 144, "output_tokens": 276 }]
}
```

The summarization here read 144 tokens and produced 276, and both figures sit in `iterations` while the top-level counts stay at 0. Your meter needs to read that array.

**Follow-up.** Understood. Which model and settings produce the summary? We assumed some fixed internal configuration.

**Reply.** The call is configured by the compaction request that you send. It runs with that request's model, system prompt, tools and thinking settings.

**Follow-up.** We enable thinking. Does `max_tokens` apply only to the summary text?

**Reply.** No, it bounds the call as a whole, and thinking counts toward it. Leave space for a lengthy summary, since a call that hits the limit returns no summary. On Claude Opus 5.6, which writes long summaries, set it to at least 16,000, as in `max_tokens=16000`.